`RUNBOOK.md` in the Meeting SDK Windows skill of the Zoom plugin is, by its own description, "an operational convention (recommended), not a required skill file." The skill's entrypoint is a different file, `SKILL.md`. The Zoom plugin is a partner-built Claude plugin in Anthropic's `knowledge-work-plugins` repository, and the runbook states both points under its heading "Skill Doc Standard Note".